# How to Track Claude Code Setting Changes with the Compliance API

These steps collect changes to Claude Code session sharing, Claude Code managed settings and version control connections.

1. Call `GET /v1/compliance/activities` and keep paging until `has_more` is `false`. A page can contain fewer than `limit` activities while more remain.

2. In the response's `data` array, pick out the `ClaudeOrganizationSettingsUpdated` activities and loop over each one's `updates` array.

3. Handle the two session settings as booleans. `claude_ai_ccr_sharing_enabled` covers sharing of remote Claude Code sessions in Claude.ai, and `claude_ai_ccr_support_sharing_enabled` covers Anthropic support access to Claude Code sessions. Match the complete string, because both begin with `claude_ai_ccr_`.

4. For `claude_code_managed_settings`, record identifiers instead of values. The contents of the managed settings are not returned, and both value fields are always null. `settings_uuid`, `previous_version` and `current_version` are optional, and when present they identify the settings and their version numbers on either side of the change.

5. For `vcs_connections`, compare the before and after arrays. Each object has `type` (only `"github"` is listed) and `org_name`, plus optional `org_id` and a string-map `metadata`.

This Python function covers steps 3 to 5 for a single update:

```python
def describe(u):
    kind = u.get("type")
    if kind in ("claude_ai_ccr_sharing_enabled",
                "claude_ai_ccr_support_sharing_enabled"):
        return kind, u.get("previous_value"), u.get("current_value")
    if kind == "claude_code_managed_settings":
        return (u.get("settings_uuid"), u.get("previous_version"),
                u.get("current_version"))
    if kind == "vcs_connections":
        before = {c["org_name"] for c in u.get("previous_value") or []}
        after = {c["org_name"] for c in u.get("current_value") or []}
        return {"added": after - before, "removed": before - after}
```